**Safety Case and Transcript storage** is the Claude Console name for the Admin API field `inference_data_privacy.transcripts_storage`. Under Enterprise Frontier Safeguards (beta), it sends a workspace's Transcripts and Safety Cases to your Amazon S3 bucket. Give it type `external` and the same ID that `safeguards_storage` uses. One request can set both storage fields, but a failed check on either stops the entire request. The bucket must be able to receive these files. On Claude Platform, role names starting with `anthropic-efs-<RoleDigest>-` mean that it can, and fixed names such as `anthropic-efs-ingest` mean that it can't.